**I already allowed notifications for my installed Claude artifact app. Why am I asked again after tweaking my own code? I thought permissions were permanent.**

An "Allow" isn't permanent. In the Install as app beta, it covers one version of the app, so Claude asks again after any update, and your own edits count as updates. A "Don't allow" behaves differently: it stays in place until you change it yourself.

There is one gap to keep in mind. If the app loads code from another site, that code can change without triggering a new permission request. The absence of a fresh prompt therefore doesn't prove that everything the app runs is the same as when you allowed it.